**Is this session too advanced for a beginner?**

The office manager of a veterinary clinic was forwarded a training invitation and hesitated. He had never opened the tool in question and worried the hour would assume knowledge he lacked.

The invitation was for Anthropic's webinar "Building your first workflow with Cowork," and it is aimed at people in his position: Anthropic calls it "ideal for brand new users." The session gives an overview of three things. It explains what Cowork is, it shows how to get started, and it covers how to get the most value out of Cowork as an agentic partner. Anthropic's Customer Success Team leads it, and the stated aim is that attendees walk away with practical next steps for using Claude as part of their daily workflow. Starting from nothing is the expected case for this webinar.